Free-plan users of Claude get five products that every plan includes, with two caveats: their boards can't be shared by link or invite, and two of the five, Claude Whiteboards and Claude Sheets, may not appear yet because Anthropic describes them as still rolling out. Moving to a paid plan adds Claude Data, while Claude Motion comes with Team and Enterprise. The other three products in every plan are Claude Slides, Claude Docs, and Claude Design.